**Q: I keep re-explaining how we format status updates to our team's agent. Is there a better way?**

Yes, write it down for the agent. Claude Academy's rule of thumb for human-agent teams is that when you explain the same thing twice, you turn it into written instructions for the agent. Your status update format has already crossed that line. Agent Skills are built for this purpose: written skills let an agent reuse your team's ways of working. To learn how, Claude Academy has a tutorial on teaching Claude your way of working using skills, plus the course "Introduction to agent skills" for engineering teams. The Agent Skills overview in the docs is the technical reference for whoever sets the agent up.